Profiling a dataset starts with reaching it, and two routes are possible. An uploaded file in CSV, Excel, Parquet or JSON format gets loaded into a working dataset, with column types inferred from its contents. A warehouse table, reached through a connected data warehouse MCP server, needs its name resolved first (schema prefixes handled, matches suggested if ambiguous), then its metadata queried for column names, types and any available descriptions, and then profiling queries run on live data. These instructions to Claude form the "Access the Data" step of `/explore-data`, a skill in the data plugin of anthropics/knowledge-work-plugins.